**Q: Before I commit time to the Description and Discernment lesson in Claude Academy's "AI Fluency for Creative Work" course, what will I actually be able to do at the end?**

The lesson aims at three abilities. You will be able to describe your practice across what you make, how you make it, and how you work. You will be able to convert those descriptions into explicit standards for evaluating work, whether the work is yours or an AI's. Finally, you will be able to test those standards against your own past work. The abilities build in that order, since the standards come from the descriptions and the test checks the standards.